Aisha writes a desktop tool for podcast producers who record over Zoom. While setting up sign-in, she finds she can send her app's one-time proof either hashed or unchanged, and she must pick one.

The setting is `code_challenge_method` in PKCE (Proof Key for Code Exchange), where the app derives a `code_challenge` from a random secret called the `code_verifier`. According to the Zoom plugin's PKCE guide in Anthropic's knowledge-work-plugins repository, Zoom supports two values. `S256` is a SHA256 hash of the verifier; the guide recommends it and lists it as supported by all OAuth 2.0 servers. `plain` sends the verifier as-is with no hash, is weaker, and is for legacy support only.

The guide says to always use S256 and avoid plain:

```javascript
authURL.searchParams.set('code_challenge_method', 'S256');
```